Jonas, a growth equity analyst, builds each deal model by copying figures out of research platforms into a blank workbook, and the job takes days. He wants a spreadsheet with live formulas that he can review and adjust.

Claude can produce one. Jonas first connects Claude to his data platforms by browsing the connector library in settings and enabling connectors, which give Claude access to providers such as S&P Global, Daloopa, and Box. He then points Claude to the deal he is evaluating, being specific about deal parameters, key questions, and timeline. His prompt might begin, "$75M growth equity stake at 3.6x ARR entry, exit at 7.0x in year 5," and ask for an Excel model with base, upside, and downside scenarios. Claude returns working spreadsheets for the financial analysis. Jonas reviews the assumptions and edits directly in Excel with the formulas intact.